**Questions about whose access Claude Tag uses**

*Does Claude act as itself or as me in a channel?*
Either, depending on the tool. Claude works with one of two kinds of access. The team's connections are tools linked to the channel, and in them Claude has an account of its own and acts as itself, which lets the team see who did what. Personal connectors are tools from your own Claude account, usable in a channel where that is available to your organization. In those, Claude acts under your name and only for you.

*Can Claude do everything in a team tool that I can?*
Not necessarily. The limit is whatever Claude's account in that tool permits, and your admin sets up that account. Actions there show up under Claude's account rather than yours.

*Can Claude change things through my personal connectors, or only read?*
It can make changes, and they are made in your name, the same as in a direct message (DM).

*Could a colleague in my thread tell Claude to do something in my inbox?*
No. Your connectors serve your requests alone, and other participants in the thread cannot direct that work.

*If only I can direct my connectors, is the work hidden from the channel?*
It is not. Control and visibility are separate matters: in a public channel, everyone sees the work Claude does, including the replies it posts after using your connectors. Restricted information should go to a private channel, and work meant for your eyes only should go to a DM.